**`error.details.error_code` on Delete Spend Limit**

`error.details.error_code` is the place in the response body where the Claude API's beta Delete Spend Limit endpoint (`DELETE /v1/organizations/spend_limits/{spend_limit_id}`) reports its endpoint-specific error codes. Two codes are listed for the endpoint, `sandbox_egress_restricted` and `spend_limits_admin_api_writes_not_enabled`, and each comes with HTTP status 403. Like any method of the Claude API, Delete Spend Limit can also return the general HTTP errors.